**Briefing for administrators: gateways, hosts and providers in Claude Code 2.1.300**

Four items in Claude Code 2.1.300 concern teams that run Claude Code through a gateway, a managing host or Claude Platform on AWS.

**Gateway startup.** The `claude gateway` command became stricter about its policy. If the policy holds a `desktop:` key that Claude Desktop cannot use from a gateway, the command stops at start and names the key. Earlier versions started anyway with a warning, so a policy that used to start with that warning now needs the named key dealt with.

**Managed settings in Claude Desktop.** The Code tab of Claude Desktop applies managed settings when `forceLoginGatewayUrl` names an Anthropic-operated gateway that serves the session's hostname. One requirement comes with this: the gateway must be reachable at start.

**Host-managed sessions.** Sessions running with `CLAUDE_CODE_PROVIDER_MANAGED_BY_HOST` now ignore several kinds of variables when they appear in settings: CA-bundle, tool-proxy, git TLS and git config variables. `SSL_CERT_FILE` is one example. Under Claude Desktop the rule is narrower, and these variables are ignored only in project settings.

**Advisor on AWS.** The `/advisor` command arrived on Claude Platform on AWS. Its availability does not start an advisor. None runs until the user picks one with `/advisor`, the `advisorModel` setting or the `--advisor` flag. To turn the advisor off, set this variable:

```bash
CLAUDE_CODE_DISABLE_ADVISOR_TOOL=1
```